**Judging a skill's output the same way every time**

After building a skill that has Claude do part of their work, a scientist needs a method for deciding whether a result is good, and one that can be applied again to later results. The method is to list the qualities that a good output has and to state, beside each quality, what counts as a pass. Claude Academy's AI Fluency for Scientists (beta) course calls this reusable check an eval.